Ahmed runs the servers for a music school's website. The front-end team tells him that their Zoom video page cannot send 720p until he changes something in the server's responses, and he wants to know exactly what.

The Zoom plugin's HD Video Resolution guide, in Anthropic's knowledge-work-plugins repository, explains that sending 720p in Zoom Web SDKs needs the browser feature SharedArrayBuffer. Enabling that feature requires two Cross-Origin Isolation headers from the server: `Cross-Origin-Opener-Policy: same-origin` and `Cross-Origin-Embedder-Policy: require-corp`.

In Express.js, the guide sets them in middleware:

```javascript
app.use((req, res, next) => {
  res.setHeader('Cross-Origin-Opener-Policy', 'same-origin');
  res.setHeader('Cross-Origin-Embedder-Policy', 'require-corp');
  next();
});
```

For Nginx, it gives two directives:

```nginx
add_header Cross-Origin-Opener-Policy same-origin;
add_header Cross-Origin-Embedder-Policy require-corp;
```

Ahmed adds both headers, using whichever form fits the server that delivers the page.